**All my structured outputs use Pydantic classes. How much work is 1.x for me?** Chatter in our team channel says `output_format` is dead in the new `anthropic` Python SDK, and I've got lines like this everywhere:

```python
client.beta.messages.parse(..., output_format=Order)
```

Leave those lines as they are. When the value of `output_format` is a type (a Pydantic model or class), 1.x still accepts it on the `parse()`, `stream()` and `tool_runner()` helpers and on the non-beta `messages.count_tokens()`. What your team heard about is the dict form, which moves to `output_config={"format": {...}}`.

One method sits outside this: `beta.messages.count_tokens()` never accepted a class, only a dict, and in 1.x it has no `output_format` parameter at all.